**Starting a fresh Java project on `claude-fable-5-2`. Anything about refusals I should set up on day one?**

Yes, include the server-side `fallbacks` parameter by default in new Claude Fable 5.2 code. Refusal fallbacks let a refused request fall back to another model, and on the Claude API they are opt-in. A request sent without them simply stops when it is refused.

The feature is in beta. It needs the beta header `server-side-fallback-2026-07-01`, and it belongs on the beta messages call, which in the Java SDK is `client.beta().messages()`. On the beta `MessageCreateParams.builder()`, these two calls set the parameter and the header:

```java
.fallbacksDefault()
.addBeta(AnthropicBeta.SERVER_SIDE_FALLBACK_2026_07_01)
```

Import `MessageCreateParams` from `com.anthropic.models.beta.messages`, since the non-beta package defines a class with the same name.